A model picker in a screenplay-feedback app offers `claude-haiku-5-5`, `claude-sonnet-5-6` and `claude-opus-4-6`. The app sends only new messages per turn, and its developer has begun a lookup table guessing which models treat that behavior as finished and which as experimental.

The table needs no status column. The app depends on message threads, where the Messages API keeps a conversation on the server for a short time and rebuilds it before calling the model. Message threads are in beta on every model that supports them, so the status is identical for all three choices, and switching to a newer or older supported model does not change it.

The request code can therefore attach the beta header `message-threads-2026-08-12` whenever it sends `thread`, with no per-model branch. What remains worth checking is whether a model is supported; these three are, as are `claude-fable-5-2` and `claude-opus-4-5-20251101`.